An operator who wants to run the complete Claude Managed Agents service, and not just one piece of it, needs more than a place for tool calls to execute. The API, the agent loop, the storage and the sandboxes must all be hosted by that operator. This arrangement is named Self-hosted Claude Managed Agents. A team that chose self-hosted sandboxes by mistake would get less than it wanted, since that narrower feature hosts the execution of the agent's tool calls and no other part of the service.